**Decision guide: which setting controls the model in Claude Code on Amazon Bedrock?**

**One version per model family.** Set the `ANTHROPIC_DEFAULT_*_MODEL` environment variables, which each configure one inference profile for a family.

**Several versions of one family in the `/model` picker, each with its own application inference profile ARN.** The environment variables can't do this, so put `modelOverrides` in your settings file. Picking a mapped version sends the Amazon Bedrock call to its ARN:

```json
{
  "modelOverrides": {
    "claude-opus-4-7": "arn:aws:bedrock:us-east-2:123456789012:application-inference-profile/opus-47-prod",
    "claude-opus-4-6": "arn:aws:bedrock:us-east-2:123456789012:application-inference-profile/opus-46-prod"
  }
}
```

**All users on Claude Opus 5.5 because you need zero data retention.** In managed settings, give `ANTHROPIC_DEFAULT_OPUS_MODEL` an ID such as `us.anthropic.claude-opus-5-5`, dropping `us.` on Mantle. The pin is only half of the requirement, since you also need a confirmation from your AWS or Anthropic account team.

**A specific version for one session.** Start the session on a specific Sonnet or Opus version, for example with `--model`. The matching alias follows that version for the session unless you had already pinned it, and the startup check for the replaced default is skipped. Passing an alias like `opus`, or an unrecognized ID like an application inference profile ARN, doesn't count as a pin.

**Control over the inference profile prefix.** Pin a model ID for terminal sessions. On the Invoke API, requests can go to a `global.` profile in cases such as these: you or your settings select a later version by its Anthropic model ID; the account lists Opus 5.5 and 5.6, or Sonnet 4.5 and 5.6, only under `global.`; or the startup checks time out and your prefix isn't an EU or Asia Pacific one.